**Weird one: requests from our workspace get rate limited on the Claude API even though the organization's limit has plenty of room. Most of our input comes from the cache. What's going on?**

Check whether the workspace has a limit of type `input_tokens_per_minute`. That type counts every input token, cache reads included, so it can reject requests that read mostly from the cache while the organization's limit still has headroom. On current models the organization's input-token limit is usually of type `input_tokens_per_minute_cache_aware`, which doesn't count cache reads.

To remove the override, send that type with `"value": null` to Set Workspace Rate Limits (`POST /v1/organizations/workspaces/{workspace_id}/rate_limits/{rate_limit_id}`, beta organization API). The change takes effect within about an hour.